**We already run Datadog. Can Claude Agent SDK telemetry go there, and how much wiring does cost tracking need?**

Tracing in the Claude Agent SDK is OpenTelemetry-native, so it plugs into an existing observability stack such as Grafana, Datadog, Honeycomb or Langfuse. The SDK shares the Claude Code runtime, which exports OpenTelemetry (OTel) metrics and events when you enable it:

```bash
export CLAUDE_CODE_ENABLE_TELEMETRY=1
export OTEL_METRICS_EXPORTER=otlp
export OTEL_LOGS_EXPORTER=otlp
export OTEL_EXPORTER_OTLP_PROTOCOL=grpc
export OTEL_EXPORTER_OTLP_ENDPOINT=http://your-collector:4317
```

Cost tracking needs no extra wiring. Per-turn cost and token usage are on every `ResultMessage`, the last event that `receive_response()` yields in Python, as `.total_cost_usd` and `.usage`. The export is optional, and the agent runs identically whether telemetry is on or off.